**An exported token is visible to sandboxed commands**

If you export a secret such as `GITHUB_TOKEN` and it is part of Claude Code's environment, the shell commands Claude runs can read its value even when they are sandboxed. Those commands reach Claude Code's environment, secrets included, until you change a sandbox setting. This is the default for Bash sandboxing, the Claude Code feature in which the operating system restricts file writes and network hosts for shell commands.